**Finding templates and playbooks as an existing partner**

Tomás recently became a delivery manager at a firm that already works with Anthropic. He has a client kickoff next week and would rather start from prepared material than draft every document from a blank page. He asks a colleague where partners get that sort of thing.

His colleague points him to the Claude Partner Portal. It serves partners who are already working with Anthropic, and they log in to access resources, templates and playbooks. The entry appears as "Partner Portal" on Anthropic's partners page at claude.com/partners.

The condition matters. Tomás's firm has an existing relationship with Anthropic, so the Partner Portal is the right place for him. An organization that isn't yet a partner has a different route on the same page: applying to the Claude Partner Network, Anthropic's partner program.